`settingSources` (`setting_sources` in Python) is how the Claude Agent SDK finds skills, the markdown files that hold specialized knowledge and workflows. Discovery happens on the filesystem: with `"project"` in the list, for instance, skills in `.claude/skills/` are found automatically. If the `skills` option on `query()` is left out, the discovered user and project skills are enabled and the Skill tool is available, which matches how the Claude Code CLI behaves.

```python
from claude_agent_sdk import ClaudeAgentOptions

# skills is omitted: discovered user and project skills are enabled
options = ClaudeAgentOptions(setting_sources=["user", "project"])
```